A colleague sent Tomasz a repository that adds a handy pane to Claude Code, and he wants to know whether it reads files or goes online before he installs it. The add-on is a mod, a plugin whose JavaScript or TypeScript hooks run inside Claude Code with his permissions and without a sandbox.

Claude Code can list its behavior in advance. To do anything outside its own code, such as draw, add a command, call a model, read a file, start a process, or make a network request, a hook has to call the mods API. No other route exists. Tomasz clones the repository and runs this in his shell, which doesn't run the mod:

```bash
claude plugin validate ./some-mod
```

The `hooks:` lines show the events the mod handles, and the `calls:` lines show what it asks Claude Code to do.